Checkatrade's plugin listing in the Claude marketplace makes a claim about the UK tradespeople that Claude can find through it: "Every tradesperson is background-checked and rated by real customers." The listing offers this as the reason users can "hire with confidence." The statement covers two things, a background check and customer ratings, and it is the listing's own description of the network.